**Renaming a team's group after a reorganization (Claude Enterprise)**

After two teams merge, you might want to rename one Claude Enterprise group, move people into it, and delete the other. The Admin API can do each of these steps, and it can create new groups as well. Check the origin of each group first: when the identity provider provisioned a group, it controls the group's name and member list, and the group shows `source_type: "scim"`. Those groups are out of the API's reach. For the rest, the key needs one scope for these writes, `write:rbac_groups`.